**Applying all administrator-delivered policies at once in Claude Code**

By default, Claude Code reads most managed keys from the single source it selects. An organization that delivers policy through several admin sources, for example server-managed settings plus a managed settings file, can have all of them applied on v2.1.242 or later. There is a risk: hooks, `permissions.allow` rules and other list entries from lower-ranked sources join the policy, so this is appropriate only where developers have no way to create or edit an MDM policy or managed settings file. The switch is `managedSourcesBehavior` with the value `"merge"`, placed in the top-ranked deployed source. Machines without server-managed settings need it in their MDM profile too.